**A `$ref` buried three levels down**

*I thought only the top level of a tool schema was restricted. My `$ref` is nested inside a property. Is that allowed?*

It's rejected. For a custom tool in Claude Managed Agents (beta), the API refuses reference keywords such as `$ref` anywhere in `input_schema`, whatever the depth. The top-level-only rule you're remembering covers `oneOf`, `anyOf`, and `allOf`.

Generators such as Pydantic can factor schemas into `$defs` and point to them by reference. Inline those definitions before declaring the tool. Replace this property:

```json
{ "address": { "$ref": "#/$defs/Address" } }
```

with the definition itself:

```json
{ "address": { "type": "object", "properties": { "city": { "type": "string" } } } }
```

The same applies to tools wrapped from an MCP server, where the inlining is up to you.